# How to allowlist MCP servers in Claude Code managed settings

MCP servers give Claude Code extra tools, and engineers, projects and plugins can all add them. A platform team restricts them through managed settings, the admin-owned Claude Code policy, using two keys that have to be set together.

1. **List the approved servers.** `allowedMcpServers` can identify a server by URL. The entry below approves an organization's deployment servers.

2. **Make that list the only one.** `allowManagedMcpServersOnly` causes the managed list to be the sole allowlist in effect.

   ```json
   {
     "allowManagedMcpServersOnly": true,
     "allowedMcpServers": [
       { "serverUrl": "https://deploy.example.com/*" }
     ]
   }
   ```

3. **Confirm that both keys are present.** By itself, `allowManagedMcpServersOnly` imposes no restriction. When the managed settings lack `allowedMcpServers`, any server that gets past the denylist loads.

4. **Account for local servers.** In a list made up entirely of URLs, as this one is, MCP servers that run as a command on the engineer's machine are blocked.

5. **Tell engineers what to expect.** A server declared in a `.mcp.json` file loads only when it matches the list, and `claude mcp add` refuses a server that does not match.

6. **Handle built-in servers separately.** Servers that ship inside Claude Code, Claude in Chrome among them, are not checked against the allowlist. Leaving one off the list has no effect on it. To block it, add an entry to `deniedMcpServers`.

Adapt these values before rollout. A sample lockdown file is a starting point to be customized for your own environment. Every deny rule in a managed settings file takes some capability away from engineers, and how strict the file should be depends on the data classification of the repo.